A solo advisor has not connected a custodian to his tools and expects his review prep to be full of placeholders waiting for data that will never arrive. The `/pre-meeting` template in Anthropic's Claude for Financial Advisors plugin is written to avoid that.

A "— pending" marker may name only a system that the prep actually reads. With no custodian connected, the marker never names the custodian: the "Open account alerts" line and the "Scheduled transfers" item are omitted instead. The same approach applies to analytics. When no analytics ran, whether because the platform isn't connected or because the advisor declined the save, the "Current positioning" line is omitted, never marked "pending" and with no line saying it wasn't run. The portfolio analytics block is omitted too. His document shows only what his setup can supply.